**Understanding an automated fix from its pull request**

A reviewer looking at a machine-made change needs to know the failure, its cause and the remedy. One sample pull request supplies these in parts titled "Error", "Root Cause" and "Fix Implemented", and it shows the corrected model ID in `lib/ai/providers.ts`. That example, from the Claude with Amazon Bedrock course, reflects the clear documentation benefit of automated debugging with Claude: every fix arrives with a detailed account of the problem and its resolution.